Once a streamed reply from the Claude Messages API ends, a Python app has four main outcomes to tell apart. A reply that Claude finished is reported as `end_turn`. One that hit the length limit and is incomplete shows `max_tokens`. When Claude declined to respond, the value is `refusal`, and the text should be thrown away and removed from the user's screen. A stream that ended early gives `None`, which calls for the same handling as an interruption. In the Anthropic Python SDK, each of these appears in the reply's `stop_reason`.